**Q: I assumed the C# LSP plugin for Claude Code does all its C# analysis by itself, with nothing else underneath. Is that right?**

No. The C# LSP plugin is powered by a separate language server called csharp-ls, which is based on Roslyn. A language server is the program that analyzes the code and reports what it finds, and the plugin's job is to integrate csharp-ls into Claude Code. The two names are easy to confuse: csharp-lsp is the plugin in the Claude plugin marketplace, and csharp-ls is the Roslyn-based server behind it. Because they are separate pieces, csharp-ls gets installed alongside the plugin.